**I'm building a "show reasoning" panel in a C# app on Sonnet 5. I assume the reasoning text comes back automatically once thinking is active?**

On that model it does not. The thinking display defaults to omitted on Sonnet 5 and later, and an omitted display means the thinking text you read is empty. The same default applies to Fable 5/5.1/5.2, Mythos 5/5.1/5.2 and Opus 4.7 and later.

To get text for your panel with the Anthropic C# SDK, opt in through the `Display` property of `ThinkingConfigAdaptive`, the adaptive thinking setting on `MessageCreateParams`:

```csharp
Thinking = new ThinkingConfigAdaptive { Display = Display.Summarized },
```

After that, read each `ThinkingBlock` in the response's `Content`, for example with `block.TryPickThinking(out ThinkingBlock? t)`, and show `t.Thinking`.